Priya leads a software team and wants Claude to plan her sprints the same way every time. She opens an editor and realizes she doesn't know what to write first. Anthropic's "The Complete Guide to Building Skills for Claude" advises identifying 2-3 concrete use cases before writing any code. Each use case has a trigger (what the user says), steps and a result. In the guide's sprint-planning example, the trigger is "help me plan this sprint" or "create sprint tasks", four steps work through Linear via MCP, and the result is a fully planned sprint with tasks created.

The guide also gives Priya four questions to ask. What does a user want to accomplish? What multi-step workflows does this require? Which tools are needed, built-in or MCP? What domain knowledge or best practices should be embedded?